Amara is debugging a travel-planning agent and clicks on a Claude request in her tracing backend. She finds the model, the duration and the token counts, but the traveler's question and Claude's answer are missing, and she suspects a broken exporter. The exporter is fine. This is the `content_mode` setting of the `anthropic` SDK's OpenTelemetry tracing (beta), which controls what goes onto spans. In `metadata_only` mode, spans carry identifiers, timing, token counts, and the names and descriptions of her tools and agents. Prompts and responses are left off.

She can confirm the mode in Python:

```python
print(client.open_telemetry)
```

A client created with no tracing arguments shows `'content_mode': 'metadata_only'` under `traces`. Her tool names and descriptions will still appear in the backend in this mode.